**My tunnel shows a "Needs certificate" badge in the Claude Console. How do I clear it?**

Register your CA certificate. In the manual install of MCP tunnels on Claude Platform (research preview), you do this yourself after generating the CA with `openssl`.

Open the tunnel detail page, scroll to **Certificates**, and click **Add certificate**. You can upload `data/ca.crt` with **Choose file**, which accepts `.pem`, `.crt` and `.cer` files. Alternatively, print the certificate and paste its contents:

```bash
cat data/ca.crt
```

Once a certificate is registered, the **Needs certificate** badge beside the tunnel's name goes away. Anthropic uses that registered CA to verify the inner TLS handshake with your proxy, the container that routes requests to your MCP servers.